**Need the curl call to archive a Managed Agents session thread on Google Cloud, the Anthropic managed option.**

This is the Archive Session Thread request (beta) for Google Cloud (Anthropic managed):

```bash
curl https://claude.googleapis.com/v1/projects/$ANTHROPIC_GOOGLE_CLOUD_PROJECT/locations/global/workspaces/$ANTHROPIC_GOOGLE_CLOUD_WORKSPACE_ID/invoke/v1/sessions/$SESSION_ID/threads/$THREAD_ID/archive \
    -X POST \
    -H 'Content-Length: 0' \
    -H 'anthropic-version: 2026-10-21' \
    -H 'anthropic-beta: managed-agents-2026-04-01' \
    -H "Authorization: Bearer $(gcloud auth application-default print-access-token)"
```

Four variables fill the URL: the Google Cloud project, the workspace ID, the session ID and the thread ID. The POST has no body, and it sends `Content-Length: 0`. The access token is produced inline by the `gcloud` command when the shell runs the request, so no Anthropic API key appears in it.